**Why `..` doesn't belong in a Claude Code marketplace path**

Climbing out of `.claude-plugin/` with `..` is a mistake when you point a Claude Code plugin entry at a plugin stored in the marketplace directory. Relative `source` values in `marketplace.json` don't start in the folder that holds the file. They start one level up, in the directory containing `.claude-plugin/`, which is called the marketplace root. A plugin copied into `plugins/` there is written as `"./plugins/my-first-plugin"` and not as `"./../plugins/my-first-plugin"`.